**Q: Every product in our catalog gets the same three outputs: headline, short blurb, long description. Do I need an LLM to plan that split?**

You don't. When the subtasks are always the same, the Claude Cookbook's Python recipe "Orchestrator workers" (December 19, 2024) recommends pre-defined parallelization, meaning that you fix the subtasks in your code ahead of time and no model has to choose them.

The orchestrator-workers pattern differs in exactly this respect: a central orchestrator LLM examines each input, determines the subtasks at runtime and passes them to worker LLMs. That flexibility takes N+1 LLM calls, one for the orchestrator plus one per worker. With three outputs that never vary, the orchestrator has nothing to decide, so the simpler approach fits.